Whether an eligible Claude plan was bought through Claude for iOS, Claude for Android, or elsewhere, its monthly Claude API credits are claimed by opening claude.ai in a web browser. The subscriber chooses a Claude Console organization to receive them and agrees to the program terms by linking it. That choice is made in the **API credits** section, reached through **Organization settings > Billing** for Team or **Settings > Billing** for Max and Ultra.